Going straight to the same-tier successor model at low effort is a defensible entry for a Claude migration under two joint conditions. The total eval budget covers only a cell or two, where a cell is one model at one effort setting, and the round-0 diagnostic reads "exception class". The shortcut accepts a risk: it may miss a cost inversion, the case in which a higher model tier turns out to be cheaper.